Every service at a ticketing marketplace inherits a shared set of monitoring environment variables, and one of them selects where logs are exported. The agent server got the set too, with no visible effect on release 0.18.0. The team is about to upgrade self-hosted Claude Managed Agents to 0.20.0 and has no plan to ship the server log anywhere.

The inherited variable is `OTEL_LOGS_EXPORTER`. Release 0.18.0 ignores it, and release 0.20.0 acts on it. With the value `otlp`, the server log goes to the team's OpenTelemetry collector, and lines in that log can identify people.

Since the marketplace doesn't want the export, it unsets `OTEL_LOGS_EXPORTER` for the new release. A team that does want the server log in its collector keeps `otlp`, knowing what those lines can contain.